**Form field or JWT content? Where to read each value in a Claude Managed Agents token request**

When Anthropic asks your authorization server for an access token on behalf of a Claude Managed Agents agent, the information arrives in two layers. The outer layer is a form-encoded POST that follows RFC 7523 and carries no client ID or secret. The inner layer is the workload authorization grant (beta, by request), a JWT in the `assertion` field whose header and claims your server must be able to inspect.

| Value | Layer | What to compare it with |
| --- | --- | --- |
| `grant_type` | Form | `urn:ietf:params:oauth:grant-type:jwt-bearer` |
| `resource` | Form | The MCP servers this customer may use |
| `scope` | Form, possibly absent | The scopes the caller is allowed |
| `iss` | Grant | A stored customer issuer, matched exactly |
| `aud` | Grant | Your server's own issuer URL |
| `aud_tenant` | Grant, if you use it | Accounts of the customer that `iss` identifies |

Some rows need comment. `resource` echoes the value in your protected resource metadata, the same document from which Anthropic picks the first listed authorization server when there are several. If `scope` (for example `tickets:read`) is missing, evaluate your default scope instead.

The customer issuer is the Anthropic URL for the organization running the agents, which differs from your issuer. Accept `aud` as a string or as a one-item array, never an array with additional audiences.

`aud_tenant` is an identifier such as `acme-prod` that you hand out when customers can have several accounts. Once you rely on it, reject grants that lack it, and issue the token for the account it names.